**PostCompact hook event**

PostCompact is the Claude Code hook event that fires once a compact operation has completed. Its job is to react to the newly compacted state of the conversation, for example by logging the summary that compaction generated or by updating external state. A PostCompact hook has no decision control. Claude Code also discards the `systemMessage` and `continue` fields if the hook returns them in its JSON output.